**Pull request: add a case comparison and round history to the hillclimb page**

This change extends our static results page, the extra file we keep next to `report.html` for a hillclimb in the Claude API eval workflow. In a hillclimb, each round tries one change and scores the resulting variant on the eval cases.

*What is added*

- A per-case table below the variant table. Each case has one row, the scores of all variants sit side by side, and rises and falls are marked. The page could either make this table sortable or group it by `tags[0]`, the first tag on each case. We chose grouping, so every group also shows a mean.
- A history entry for each round, made of the first line of that round's `change.md` and its diff. Transcript lines are quoted only when `change.md` already quotes them, so the script pulls no excerpts from transcript files.
- Counts of errored and truncated attempts, printed beside each mean. The earlier draft averaged those attempts in, which was wrong. They are now excluded from every mean.

*What is deliberately not added*

- No chart. It is optional, and if we draw one later it will plot only what was tried in each round, in order.
- No side-by-side transcript view. That is an extra to build when the user asks for it, and nobody has asked.